The 7-calendar-day limit on answering a Safety Case covers your team's part of the work: writing a valid response file to `review-responses/` in the Case bucket. A Safety Case is an investigation request from Anthropic in Enterprise Frontier Safeguards (beta). Because Anthropic checks that prefix on a schedule, a file written on day 7 might be read after the period ends. That response still counts as on time, provided the file is valid.